In a planning meeting for a city library's chat assistant, one engineer proposes shipping the prompt as it stands. Test patrons tried a few rude and off-topic messages, and the assistant, built on the Claude API with `claude-opus-5-6`, handled them. Another engineer wants checks around it.

The second engineer has the better plan. Anthropic describes Claude as inherently resilient to misuse, out-of-scope queries and inappropriate responses, and still advises additional steps for a deployed chatbot, especially in customer service. Those steps are input and output guardrails: controls on what reaches the model and on what reaches the patron.

For input, the team can add harmlessness screens and input validation against jailbreaks. For output, it can ground responses with fact-checking and citations, cross-check them against library policies and known facts, block unauthorized promises, and keep the assistant's style and character consistent through long conversations.